A backend developer is sketching the data types for an inventory tool before writing any network code. He knows that he will look up tunnels one ID at a time through the Claude API, and he needs to know what kind of thing comes back so that he can name his own type sensibly.

The Get Tunnel endpoint, `GET /v1/tunnels/{tunnel_id}`, returns a `BetaTunnel` object, which represents an MCP tunnel. One ID goes in and one object comes back, so his lookup function returns a single value and not a list. In the example 200 response, the object's `type` field is `"tunnel"`.

He names his own type after `BetaTunnel` and adds a comment about the conditions: the endpoint is part of the Tunnels API, which is in research preview, requires the `anthropic-beta: mcp-tunnels-2026-06-22` header and may change without a deprecation period.